**Q: Tried `runner.UntilDone()` in Go by analogy with Claude's Python SDK. What's the real method, and what does it return?**

The Go method is `RunToCompletion(ctx)`, and it returns the final message plus an error. It belongs to the tool runner, the beta helper that runs Claude's requested tools and sends back the results. `NewToolRunner` takes a `[]anthropic.BetaTool` slice first, holding tools you've already defined, then `BetaToolRunnerParams`, which wraps the request in `BetaMessageNewParams`:

```go
client := anthropic.NewClient()
ctx := context.Background()
runner := client.Beta.Messages.NewToolRunner(
	[]anthropic.BetaTool{getWeather, calculateSum},
	anthropic.BetaToolRunnerParams{
		BetaMessageNewParams: anthropic.BetaMessageNewParams{
			Model:     anthropic.ModelClaudeOpus5_6,
			MaxTokens: 1024,
			Messages: []anthropic.BetaMessageParam{
				anthropic.NewBetaUserMessage(anthropic.NewBetaTextBlock("What's 15 + 27?")),
			},
		},
	},
)

finalMessage, err := runner.RunToCompletion(ctx)
if err != nil {
	log.Fatal(err)
}
```

Check `err` before reading `finalMessage.Content`.